**Does every user have to sign in for the Claude Desktop bootstrap fetch?**

*I assumed a per-user login is always mandatory before Claude Desktop can pull config from our bootstrap server. We already have a headers helper script that supplies a bearer token. Do people still need to log in?*

Not necessarily. When `bootstrapOidc` (the key that describes your OpenID Connect identity provider) is unset, Claude Desktop accepts the headers printed by the `bootstrapHeadersHelper` executable as enough authentication, and it requires no per-user sign-in for the bootstrap fetch.

Mind the precedence if a per-user sign-in runs as well. In that case the token from the sign-in wins the `Authorization` header, taking priority over the value that your helper printed. `bootstrapHeadersHelper` is available since Claude Desktop 1.32885.1.